Step 1 of the buyer-list skill, in the Investment Banking plugin of Anthropic's anthropics/financial-services repository, is titled "Understand the Target". It gathers five kinds of information about the company being sold. These are its description, sector and business model; its revenue, EBITDA and growth profile; its key assets and capabilities, namely IP, customer relationships, geographic footprint and team; its expected valuation range; and the seller's preferences on strategic versus financial buyers, management continuity and timeline.